A community theater's script adaptation tool resends refused scenes to a second Claude model, attaching the token that makes the resend cheaper. One evening the API rejects such a retry, and the volunteer developer worries that a long cached play has just been charged for with nothing to show.

It hasn't. Under fallback credit, the Claude Platform beta enabled by `fallback-credit-2026-07-01`, a rejected retry isn't billed, so that attempt belongs in the tool's records at zero cost. The case differs from a best-effort retry, which succeeds at the normal price when the token fails. That retry is billed and is never credited later. For the next step after a rejection, Anthropic's example "Recovering from a rejected fallback credit retry" shows how to step down through simpler retries without running server tools twice.